Claude Chat and Claude Cowork fit different goals and different kinds of work. Chat fits a goal that the user is still working out, where the work amounts to a few turns of back-and-forth. Cowork fits a user who already has a clear deliverable in mind, where the work is multi-step, multi-source or long-running. How settled the goal is and how large the work is are two of the ways to tell the modes apart.